Counsel at a university wants each important email recorded consistently, with the day the event happened kept apart from the day it was filed. Anthropic's claude-for-legal repository provides this in the employment-legal plugin's internal-investigation skill, which appends every surfaced item to `log.yaml` in this shape:

```yaml
- entry_id: [auto-increment]
  entry_type: [interview / document / attorney-note / gap]
  date_of_event: "[date the event occurred — not when logged]"
  date_logged: "[ISO datetime]"
  source: "[witness name/role, or document filename/description]"
  source_type: [complainant / respondent / witness / document / attorney-note]
  issues: ["[which investigation issue(s) this entry relates to]"]
  significance: [high / medium / background]
  summary: "[what this entry adds to the record — 2-5 sentences]"
  quote: "[verbatim quote if significant — otherwise empty]"
  contradicts_entry: [entry_id or null]
  corroborates_entry: [entry_id or null]
  credibility_note: ""
  pull_criterion: "[which criterion triggered — for documents]"
  privilege: attorney-work-product
```

The two date fields meet her need. `contradicts_entry` and `corroborates_entry` link an item to other entries. The skill warns that marking a file does not itself create privilege.